# Questions from a team that is starting to use skills on a Claude Team plan

A skill packages instructions, scripts, and resources for one kind of task, and its `SKILL.md` file holds the instructions. These answers apply to claude.ai and the Claude desktop app.

**If we turn on many skills, does Claude read all of them in every conversation?**
No. At the start, Claude sees each skill's name and one-line description. It reads the `SKILL.md` instructions once a request matches that description, and it opens scripts or reference files only when the instructions point to them.

**Why does the description get so much attention?**
Claude sees the description before it uses the skill, and a request is matched against it.

**Do we have to name a skill to use it?**
Describing the task is enough when the skill is turned on and the task matches its description. Anyone who wants to pick a particular skill can type `/` in the message box and select it.

**Can we tell whether a skill is being used?**
On Team and Enterprise plans, a skill's page can show **Adoption** and **Activity** figures for how much the organization has used it. When you open the skill from your own list, the page can also show a **You** figure for your own runs.

**What should we be careful about?**
The most significant risks are prompt injection and data exfiltration. Prompt injection lets Claude be manipulated to execute unintended actions. Data exfiltration results from malicious package code or prompt-injected data leaks. Install only skills that come from trusted sources.